Yuki, a financial analyst, set Claude to produce a summary on a schedule and also had it draft some files during a Cowork session in her forecasting project. She wants to upload the results to the team's shared drive but can't work out where they landed on her Mac.

Her company uses Claude Desktop on 3P, which is Claude Desktop running inference through a third-party provider. There, the location depends on the kind of output:

- Claude writes artifacts and scheduled-task results to `~/Claude/` in the user's home directory.
- In Cowork sessions, files that Claude creates in a project are saved in the project's folders.

Yuki finds the scheduled summary in `~/Claude/` and the drafts in the forecasting project's folders. Because projects aren't shared between users in Claude Desktop on 3P, she copies both to the shared drive for her colleagues.